**Q: So in the commerce-agents telecom portal, once the agent stages a change, I just type my approval in chat and it goes live, correct?**

A: Not by default. In the telecom example (ACME Mobile) of Anthropic's anthropics/commerce-agents repository, a staged merchant change, such as a plan price move prepared for review, is applied by the button on its preview card. An approval typed in chat does not apply it under the default setup. To let a chat approval apply the change, set this variable:

```bash
MERCHANT_REQUIRE_HOST_APPROVAL=0
```

With that setting, approving in the conversation is enough to apply the staged change. Without it, the preview card's button is what applies it.